**Q: Does my backend have to stay connected to a third-party MCP server and relay every tool call, or can Claude's Messages API reach it without me?**

A: Your backend can skip the relaying if you use the MCP connector, a beta feature of the Messages API. With the connector, Claude calls tools hosted on a remote MCP server directly, and the connection to that server is made by Anthropic, server-side.

To turn it on, send the request through the beta namespace, `client.beta.messages.create(...)`, with the beta flag `mcp-client-2025-11-20`. In the Python SDK that means passing `betas=["mcp-client-2025-11-20"]`. The request also describes the server in `mcp_servers` and refers to it by name with an `mcp_toolset` entry in `tools`.